`api_key` is the argument of `Anthropic::Client.new` that supplies a Claude API key to the Anthropic Ruby SDK. Its default is the value of the `ANTHROPIC_API_KEY` environment variable. Writing the argument out, as below, therefore gives the same result as leaving it off.

```ruby
anthropic = Anthropic::Client.new(
  api_key: ENV["ANTHROPIC_API_KEY"] # This is the default and can be omitted
)
```